The 3-statement-model skill in Anthropic's anthropics/financial-services repository points Claude to a companion file, `references/sec-filings.md`, for detailed guidance on extracting data from SEC filings such as the 10-K and 10-Q. Claude consults it if the template specifically requires pulling data from those filings. The skill says the reference is only needed when templates are being populated with public company data from regulatory filings.